Suppose a platform's customer uses Claude internally and also serves it onward to their own customers. Coverage of those downstream customers by Enterprise Frontier Safeguards (EFS) is something the platform raises with its Anthropic account team. The internal traffic can be covered, provided the customer is eligible, wants EFS, and identifies the internal requests to the platform. Internal use is as far as the EFS onboarding steps reach.